Hana's travel-planning agent talks to an external tool server that sometimes needs to ask the traveler a follow-up question. The questions never appear in her app, and the server reports that each one was declined.

Such a request for user input from a Model Context Protocol (MCP) server is called an elicitation. In the TypeScript Agent SDK, unhandled elicitation requests are declined automatically when `query()` has no `onElicitation` callback, which explains the symptom. The callback has this type:

```typescript
(request: ElicitationRequest, options: { signal: AbortSignal }) => Promise<ElicitationResult>
```

Hana passes her own function of that type:

```typescript
const options = { onElicitation: askTraveler };
```

Her `askTraveler` function receives the request and an abort signal, shows the question in her interface, and resolves to an `ElicitationResult`. The SDK calls it only when an MCP server requests user input and no hook handles the request first.